Claude in Amazon Bedrock, which serves the Messages API on the `bedrock-mantle` endpoint, runs on infrastructure managed by AWS and operates with zero operator access. That term has a specific meaning: Anthropic personnel cannot access the inference infrastructure. As a result, a developer can build a sensitive application that stays wholly within the AWS security boundary while still calling Claude.